A tourism board is piloting Claude for Microsoft 365, the add-in for Excel, Word, and PowerPoint, and wants it used only on documents chosen for the trial. Emailed reminders have not worked, but the trial documents already share a Microsoft Purview sensitivity label. In Claude for Government, **File access rules (Microsoft 365)** on the **Config** page blocks Claude on files with chosen labels, or blocks attaching them. No rules exist by default.

A rule can **Block** matching files or **Allow only matching files**, and the administrator picks the second for the trial's label. On a blocked file, members see "Claude is unavailable for this document". If the add-in cannot read a file's label, the file counts as blocked for every feature that has a rule covering it.